**Custom OpenTelemetry collector for Claude's Office add-ins**

A custom OpenTelemetry collector receives an audit trail from Claude's Office add-ins on the organization's own infrastructure. The trail includes prompts, tool inputs, tool outputs and document references. Four configuration keys belong to the feature:

- `otlp_endpoint`
- `otlp_headers`
- `otlp_resource_attributes`
- `otlp_attr_max_chars`

The collector endpoint also has CORS (cross-origin resource sharing) requirements that it needs to meet.